Grace teaches a coding bootcamp and learns best from finished samples. She wants whole, working Claude Code shortcuts for everyday jobs, such as reviewing code or running tests, to show her students.

The plugin-dev command-development skill includes an example file for this, simple-commands.md. It holds 10 complete slash command examples, covering these kinds of commands:

- Code review commands
- Testing commands
- Deployment commands
- Documentation generators
- Git integration commands
- Analysis and research commands

The code review and testing examples match the jobs Grace named, and the other categories give her material on deployment, documentation, Git and research. The file is one of two in the skill's examples layer. The other, plugin-commands.md, holds the plugin-specific examples. Claude loads the examples as needed based on the task.